**Our release checklist treats a Claude Opus point upgrade as a one-line config edit. Any reason the step from 4.6 to 4.7 deserves its own ticket?**

Give it a ticket. Claude Opus 4.7, released on April 16, 2026, differed from Claude Opus 4.6 in two ways that a model-name edit doesn't account for. It shipped with an updated tokenizer, the component that splits text into tokens, and it included API breaking changes. Anthropic told developers to consult the migration guides before upgrading, so make reading them the first task on the ticket. The list price was the part that stayed put: Opus 4.7 launched at the same $5 / $25 USD per million tokens as Opus 4.6.